While debugging a furniture-catalog assistant, an engineer notices that the ID recorded at upload time does not match the ID associated with the same catalog in a session. Worse, each new session seems to produce another ID. She starts sketching a cleanup job, afraid that duplicates are eating the account's storage allowance.

Both observations have an ordinary explanation in Claude Managed Agents (beta, header `managed-agents-2026-04-01`). Mounting a file, which means placing an uploaded file in a session's sandbox, creates a new `file_id` that refers to that session's instance of the file. The field is `fileId` in Java, `fileID` in PHP, and `FileID` in C# and Go.

These per-session copies are not counted against Files API storage limits. Mounting the catalog in session after session does not use up that allowance, so storage is no reason to write the cleanup job.